Delete Workspace Member is a beta endpoint. The Claude API reference groups it with the beta organization endpoints, under workspaces and then under members. Its route follows the same nesting, going from organizations to a workspace to a member of that workspace: `DELETE /v1/organizations/workspaces/{workspace_id}/members/{user_id}`. The endpoint's job is to remove the named user from the named workspace.